**"Job 12" in the output changes nothing about trust**

An application tells Claude "Started job 12" and later forwards output that also mentions job 12. The label matches, yet the text is still whatever the tool produced, and it calls for handling as untrusted content. In the Claude API's async tools, this follow-up block is a late result, and every late result counts as tool output whether or not it echoes the job ID.